In Anthropic's anthropics/skills repository, the canvas-design skill includes a stage titled "deducing the subtle reference," which it marks as a critical step. It comes before the canvas, the .pdf or .png artwork, is created. Claude is told to identify the subtle conceptual thread in the user's original request and to embed it within the art itself as a niche reference that is "not always literal, always sophisticated."